**Q: How does Pitch Agent's pitch-deck skill check a market share percentage?**

It divides the segment by the whole market and expresses the result as a percentage. The formula appears in `calculation-standards.md`, the calculation reference of the pitch-deck skill in Anthropic's anthropics/financial-services repository:

```
Market Share = (Segment Size ÷ Total Market Size) × 100
```

The file's example starts from a claim that an online segment worth $18bn makes up 28% of a total market worth $65bn. Dividing 18 by 65 gives 0.277, or 27.7%, which is approximately 28%, so the stated share is confirmed. Like the file's other formulas, this one is meant for verifying a figure that is already present in source data before it goes into a template.